During code review at a bike-share startup, someone notices that the sandbox definition for a fleet-report agent says nothing about network access. The author had left it blank, assuming the platform would pick something sensible.

For a Claude Managed Agents environment (the sandbox where an agent's tools execute), networking should always be set explicitly and never left to the API default. The preferred choice is `limited`, opened only as far as the job requires: the hosts it must reach go in `allowed_hosts`, and `allow_package_managers` or `allow_mcp_servers` is set to `true` when the agent installs packages or declares MCP servers.

The fleet-report agent talks to one known data host, so `limited` with that host listed covers it. The other choice, `unrestricted`, is meant only for an agent that must reach hosts nobody can list in advance.